A complex automation that once took 25 minutes to build came down to 6 minutes with Claude, largely because fewer rounds of iteration were needed to fix issues. For simple automations, the earlier 11-minute build time shrank to 115 seconds. Both reductions were reported for Agemo's AI workflow automation platform in Anthropic's case study on CodeWords.